Teams that arrive at setup without written documents can leave with some. A user who had no jurisdiction list is offered an editable jurisdiction table built from the locations just captured, and a user who had no termination checklist or severance template is offered a termination-review checklist plus a high-risk-flag memo laid out for HR partners. Each offer comes at the end of the relevant interview part, as instructed by the cold-start-interview skill of Anthropic's employment-legal plugin in the claude-for-legal repository.